More than 12.5 million active users and 88 of the Fortune Global 100 rely on the products of one developer-tools maker, according to figures in an interview article that Anthropic published on August 13, 2026. Those products range from IntelliJ IDEA and PyCharm to the programming language Kotlin, and the company behind them is JetBrains.